A person registering for the Claude Console with a business email address may be offered two paths during sign-up: join an existing organization, or continue with a personal account. The choice appears when the address matches an organization that an Admin has made discoverable. This prompt comes from organization discovery, a feature for Console organization accounts that isn't available where single sign-on (SSO) is enabled.